**A Claude Code session won't start with another organization's login**

Some sessions stopped starting after Claude Code 2.1.354 (December 21, 2026) if their login came from another organization. Running `claude auth logout` and then `claude auth login` was the stated fix. The behavior occurs when `forceRemoteSettingsRefresh` is in use together with the setting that the release changed, `forceLoginOrgUUID`.